**Q: Market caps move daily. Which date does S&P Global's earnings preview skill attach to the market cap figures in its report?**

It attaches the date on which the figure was retrieved. The Market Cap Date-Stamp rule of the earnings-preview-single skill, in the S&P Global plugin of the anthropics/financial-services repository, says market cap is reported using the `retrieval_date` column of `peer-market-caps.csv`, the file holding one market cap row per ticker. If that date differs from the report date, the difference is noted in the appendix. In this example row from the skill, the retrieval date for ticker D is 2026-02-19:

```
ticker,market_cap,retrieval_date,source
D,55900000000,2026-02-19,get_capitalization_from_identifiers(identifier='D',capitalization='market_cap')
```